A sales operations lead spends each week watching reps retype similar answers into customers' bid questionnaires, while colleagues in marketing and documentation have writing backlogs of their own. He asks how another company divided this kind of work with an AI assistant. Anthropic's Claude Enterprise case study on GitLab describes three such teams.

GitLab's sales team used Claude to quickly generate and customize responses to RFPs (requests for proposal), saving significant time on repetitive tasks. The marketing team used Claude to efficiently generate and translate content. Technical writers used Claude to rewrite and improve documentation, ensuring consistency and clarity. All three workflows were part of GitLab's internal use of Claude for Work.